At month end, a controller wants to send his auditor a direct link to the trial balance screen in TRES Finance. He has used Claude Code to make filtered ledger links before and assumes the same request will work here.

It will not, at least not through the tres-ledger-link skill in the TRES Finance plugin for Claude Code. That skill is scoped to one tab of the ledger, Transactions, and its URL rules describe only that tab. When a user asks for a link to Accounting, Roll Forward, Pivot Tables, Cost Basis or Trial Balances, the skill instructs Claude to stop and tell the user that it does not cover those tabs. The controller would get that answer instead of a URL. A request for a filtered list of transactions, by contrast, is within the skill's scope.